**Q: Most of my day is spent with our database and a couple of APIs. Is there some way to give Claude Code tools for those, or am I stuck with what ships in the box?**

You can add tools, and the mechanism is MCP server support. Connecting an MCP server to Claude Code gives it additional tools, which extends what it can do beyond file operations, terminal access and web access.

Those added tools can be specialized for databases, APIs or any other services you work with. In your case, that means connecting an MCP server that provides tools for your database or for one of your APIs, after which Claude Code has those tools available for your coding work.